**Browser toolset in Claude Managed Agents: supported?**

Not currently. The browser use tool, declared as `browser_toolset_20260801`, isn't available in Claude Managed Agents at present. It is the toolset that lets Claude navigate, read, and act on webpages in a browser that your application runs. To use it, add the entry to the `tools` array of a Messages API request and have your own application execute the calls that Claude returns:

```python
tools=[{"type": "browser_toolset_20260801"}]
```

That line is the argument to `client.messages.create` in the Python SDK. If your design depends on this particular tool, plan around the Messages API and your own browser automation, since Managed Agents doesn't offer it today.